After a minor upgrade of the `anthropic` package, a type checker might report new errors in code that calls the Claude API while the program itself keeps running as before. That outcome is permitted by the versioning policy of the Anthropic Python SDK. Although the package generally keeps to SemVer (Semantic Versioning), a minor release may carry an incompatible change that leaves runtime behavior intact and affects only static types.